A freelance developer named Tomás asks Claude to fix the Linear × Claude Managed Agents quickstart from anthropics/claude-quickstarts for a client. His worry is that any edited SDK call might contain a plausible but wrong field name.

The quickstart's `CLAUDE.md`, its project instruction file for Claude, addresses this in its first step. When a user asks to set up the bridge, get it working, or debug it, the file tells Claude to invoke the `/claude-api` skill first. That skill loads the full Managed Agents API reference: agents, sessions, environments, events, webhooks, outcomes, multiagent, vaults and memory stores. Claude is told to treat it as the source of truth for any SDK call it writes or edits, with the instruction "Don't guess field names." Exact shapes come from the skill's `shared/managed-agents-*.md` docs.